**What to check when prior authorization decision files cannot be saved**

Missing output directories, write permissions and disk space are the three items Claude is told to suggest checking when it cannot save a prior authorization decision. Those suggestions accompany the error "Cannot write decision files - Error: [message]", and the user is asked whether another attempt is wanted. The files at stake are `waypoints/decision.json` and the notification letter under `outputs/`. This procedure for a file write error is defined in Decision & Notification, Subskill 2 of the Prior Authorization Review skill in Anthropic's anthropics/healthcare repository on GitHub.